The prerequisites for offering Enterprise Frontier Safeguards (EFS) to customers on Claude Platform number two. Anthropic must have approved the company to offer EFS, and that approval doesn't in every case let the company offer it for a promptable offering. The company must also have chosen a path, because who holds the key and the bucket determines steps 3 and 4 of the setup: connecting the bucket and creating the EFS workspace.